**Q: I passed the AI Fluency for Builders quiz yesterday and my manager wants proof. Do I just send a screenshot, or is there something better?**

Send a link. After you pass the final quiz of the Claude Academy course AI Fluency for Builders, your completion badge is added to your account. You can view the badge there, and you can share a verifiable link to it. That link is what to give your manager: it is verifiable, so you don't have to rely on a screenshot. Open your account, find the AI Fluency for Builders completion badge, and share its link.